`microsoftAuthBroker` is a configuration key in Claude Desktop on 3P that decides whether sign-in for the local Microsoft 365 connector goes through the OS identity broker or the browser. `auto`, the default, uses the broker where it is available and the browser otherwise. `disabled` uses the browser every time. `required` fails the sign-in when the broker is unavailable rather than opening the browser; it is meant for Claude Desktop 1.49585.0 or later and is not supported on Linux.